A doctoral student has two things he wants Claude to remember. One is background on his dissertation topic, which matters in every chat about it. The other is a step-by-step routine for turning interview notes into a coded table, which he needs only now and then.

The Claude apps have a separate feature for each. Projects hold background knowledge that's always loaded in that project's chats, so the dissertation background belongs in a Project. Skills are task-specific procedures that Claude loads when a request matches, so the coding routine belongs in a skill.

With the skill turned on, Claude initially sees only its name and one-line description, and reads the `SKILL.md` instructions when his request fits. He can also choose it directly by typing `/` in the message box. Skills need **Code execution and file creation** to be on.